A developer of a patent search product wants a counter reading "workers finished". She increments it whenever a worker goes quiet, and some of those counted workers later start up again.

The workers are threads of a workflow run in Claude Managed Agents dynamic workflows (beta, header `managed-agents-2026-04-01`); each thread is one agent's separate event stream. A run's thread whose status is `idle` can still continue, which explains the false counts. The signal that a thread is done is its `session.thread_status_terminated` event on the primary stream, so the counter should increment there.

That event has a limit. It doesn't tell her whether the thread returned a result, and no event records a thread's result to the workflow. The counter can honestly say "finished" but can't say "succeeded". How the run as a whole ended comes from `workflow_run.status_ended`.